Between two meetings, a department head has about thirty seconds to learn how a website relaunch is going. He will not read paragraphs. He needs to see what is finished, what is under way and whether anything is flagged.

The status page that the Project Artifact plugin generates uses status pills for this purpose. A pill is a small label, and the plugin has four of them: `done`, `now`, `next` and `warn`. Together they give an at-a-glance view of progress. He can open the claude.ai page that his project lead shared, scan the pills to get the overall picture, and read the tabs in detail later if a `warn` catches his attention.